**Disclosure in the attack surface analysis**

The attack surface analysis in the Claude Security plugin for Claude Code leaves disclosure to the user. Its agents, which read the code and record what they find, are told to publish nothing and to report nothing. Any disclosure of the results is therefore something that the person who ran the analysis has to do.